**What are "MIP labels," and why are they in my Claude API responses?**

*Nobody on my team configured anything, yet a labels field appeared on some uploaded files.*

MIP labels are Microsoft Purview Information Protection sensitivity labels, the classifications such as Confidential that organizations apply to files. The Compliance API reports them for Word, Excel, PowerPoint, and PDF files that members upload to a chat or project. Anthropic reads each label from the file, which is why Microsoft Purview required no setup on your side.

The feature is in beta for Claude Enterprise organizations and has nothing to turn on. It isn't universal, though: some organizations don't get labels, such as those on a HIPAA-ready Enterprise plan or with zero data retention.